An amateur astronomy society has an agent on Claude Sonnet 4 that edits observation logs and runs scripts on brightness measurements. A member offers the notes from her own upgrade, which started from Claude Sonnet 4.5, and suggests copying them.

Her notes need three corrections before they fit a move from Claude Sonnet 4 to Claude Sonnet 5.6. Two steps must be added. The society updates the text editor and code execution tools, which this agent relies on for its edits and scripts. It also handles the context window stop reason in the code that reads responses. One step can be crossed out: replacing the `output_format` parameter belongs to the Claude Sonnet 4.5 and Claude Haiku 4.5 paths, and it is not part of the Claude Sonnet 4 path. The Claude Sonnet 4 steps also cover earlier Sonnet models, such as Claude Sonnet 3.7.